Vague feedback such as "the tone is off" has left a university admissions writer guessing which paragraph of her prospectus to change and how. She wants each problem pinned to a place, with a fix. The brand-review skill in Anthropic's marketing plugin, found in the knowledge-work-plugins repository, tells Claude to report every issue in a Detailed Findings table with four columns:

```
| Issue | Location | Severity | Suggestion |
|---|---|---|---|
```

Each issue found gets its own entry stating the problem, where it occurs in the content, how serious it is and what to do about it. Severity takes one of three values: High, Medium or Low. She can start the review with `/brand-review` and supply the text by pasting it, giving a file path or sharing the URL of a published page.